A hospital supply manager keeps purchase records in a database, contracts in a document repository and orders in a business application. She wonders whether there is any common way for an AI assistant to reach all of these places, or whether each one is a separate puzzle.

The common way is the Model Context Protocol, abbreviated MCP. In its March 5, 2026 guide "Skills explained," Anthropic describes MCP as an open standard for connecting AI assistants to the external systems where data lives. The systems it names are content repositories, business tools, databases and development environments, which match the kinds of systems she uses. MCP acts as a universal connection layer between AI applications and the tools and data sources an organization already has, and it gives Claude a standardized way to connect to them.